**`/ip-legal:matter-workspace switch <slug>`**

`/ip-legal:matter-workspace switch <slug>` sets the active matter in the ip-legal plugin of Anthropic's claude-for-legal repository; the slug is the lowercase, hyphenated name of a matter's folder. It works in three steps. First it confirms that `matters/<slug>/matter.md` exists, and if it does not, it offers `/ip-legal:matter-workspace new <slug>`. Next it edits the `Active matter:` line in the practice-level CLAUDE.md, the plugin's practice profile, to read `Active matter: <slug>`. Last, it shows the user the matter.md summary so they can confirm they are on the right matter.